**How do I get Microsoft 365 file content past our firewall in Claude Desktop on third-party (3P)?**

Export the firewall allowlist again from the Setup window, then add the new entries to your firewall or proxy rules. Since the week of December 7–11, 2026, that allowlist includes the hosts that the Microsoft 365 connector gets file content from, which is why a fresh export is needed. Anthropic gave these steps in its December 12, 2026 changelog for organizations on Claude Desktop on 3P, where Claude runs through a provider the organization chooses, such as Amazon Bedrock.